An in-house lawyer at a manufacturer has a long list of dated events for a supplier lawsuit and needs to see quickly which ones matter to the argument and which are just scenery.

The chronology skill in the litigation-legal plugin of Anthropic's claude-for-legal repository sorts events for exactly this purpose. In Step 5, it tells Claude to tag each event's significance against the case theory, using three tiers:

- 🔴 Key: the event is part of the pivot fact or a key fact for or against the client.
- 🟡 Relevant: context, pattern evidence, or support for a secondary argument.
- ⚪ Background: useful for completeness, but not going in the brief.

The pivot fact and key facts are the ones recorded for the matter, so the ranking follows that case's theory. Harmful facts can earn 🔴 as readily as helpful ones, since Key covers facts on either side.